**When a Claude Code binary download loses its connection on every retry**

Both `claude update` and `claude install` retry the Claude Code binary download if the download server connection closes partway. Should the retries fail too, the error names the failed attempt and the network error in parentheses, as in `(attempt 3/3: aborted)`. Running `claude update` adds `Failed to install native update` in front of it. The message to look for begins `The connection dropped while downloading the update`.